**I went looking for a request-wide switch that turns on calling tools from code in the Claude API and found nothing. Where is it hiding?**

The setting lives on each tool. Programmatic tool calling, where Claude's code in a code execution container calls your tools, is enabled by adding `allowed_callers` to the tool definition, beside `name`, `description` and `input_schema`:

```json
{
  "name": "query_database",
  "description": "Execute a SQL query against the database",
  "input_schema": {"type": "object", "properties": {"sql": {"type": "string"}}},
  "allowed_callers": ["code_execution_20260120"]
}
```

A definition without the field defaults to `["direct"]`, which guides a supported model such as `claude-opus-5-6` to call the tool directly, as in traditional tool use. The request also needs the code execution tool, version `code_execution_20260120` or later, in its `tools` list.